**Fast mode pricing in Claude Code**

Fast mode pricing is the per-token rate Claude Code users pay when a supported model runs in its high-speed configuration, up to 2.5x faster than standard. Each token costs more than it would at standard speed. The rate is flat: it stays the same across the full 1M token context window, so it does not step up as a conversation fills more of that window.